> After the last workflow run ends, I expected just a summary from the agent. What else can happen in that turn?

Two things can, in Claude Managed Agents (beta). First, on reading a run's result the agent may start another workflow run, so recheck your set of open runs. A fresh `workflow_run.created` means the job continues and you wait for that run's `workflow_run.status_ended` as well.

Second, if you defined an outcome with `user.define_outcome`, this same turn can start its evaluation. Evaluation is held back for as long as any run is open, and it makes no difference whether that run is running or idle. The turn where the agent reads the result is therefore a place to expect new activity, and closing the stream at the run's end event could miss it.